`data` and `next_page` are the top-level fields in a response from `GET /v1/organizations/spend_limits/effective` in the Claude Enterprise Spend Limits API. The `data` array holds one row for each current member, and `next_page` holds a cursor such as `"page_..."`. Every row names its member through `scope` and through an `actor` object:

```json
"actor": {
  "type": "user_actor",
  "user_id": "user_01AbCdEfGh",
  "name": "Jane Smith",
  "email_address": "jane@example.com",
  "deleted": false
}
```